**I'm writing my first status line script for Claude Code. How does the script actually get the session info? Environment variables?**

It arrives on standard input. Claude Code runs the command you configured for the status line, the customizable bar at the bottom of the interface, and pipes it a single JSON object on stdin. Whatever your script prints is displayed.

At the top level of that object you'll find keys such as `cwd`, `session_id`, `session_name`, `prompt_id`, `transcript_path`, `model`, `workspace`, `version`, `output_style`, `cost`, `context_window`, `exceeds_200k_tokens`, `prompt_cache`, `fast_mode`, `effort`, `thinking`, `rate_limits`, `vim`, `agent`, `pr` and `worktree`. Don't assume every one is there on each run, since several are omitted depending on the session.

```bash
jq -r '.version'
```